The Claude Cookbook's context engineering example, published March 20, 2026, measured tool-result clearing on a research agent that read eight files. Without clearing, the context peaked at 335,279 tokens. With the Claude API edit `clear_tool_uses_20250919` (beta `context-management-2025-06-27`) set to a trigger of 30,000 input tokens and `keep` of 4, it peaked at 173,137. The context remained far above the 30,000 trigger because the most recent tool results, which were large, were kept.